`Who can tag Claude` is the setting that decides who can use Claude Tag, which is Claude working in Slack on Team and Enterprise plans. It is a row on the Claude Tag page in claude.ai's Organization settings › Products › Claude Tag. To change it, click `Edit` on the row, choose an option, and click `Save`. The chosen option applies to channels and direct messages alike.